`data.id` in webhook event data was deprecated in version 1.21.0 of the Anthropic TypeScript SDK, released on 2026-12-14. In its place, the release added named resource IDs to the event data, meaning ID fields that carry the name of their resource. `session_id` is one example.

```ts
// event is a webhook event whose data refers to a session
event.data.session_id; // named resource ID
event.data.id;         // deprecated
```